`/revise-claude-md` is a slash command in the claude-md-management plugin, which lives in Anthropic's claude-plugins-official repository on GitHub. Its description reads "Update CLAUDE.md with learnings from this session". When invoked, it tells Claude to review the current session for learnings about working with Claude Code in the codebase, and then to update CLAUDE.md, the project memory file, with context that would help future Claude sessions be more effective.

```
/revise-claude-md
```